Greta is setting up a request template in her team's HTTP client so that colleagues at an engineering consultancy can inspect an agent's memory store on Amazon Bedrock. She has the URL and the AWS credentials in place and is unsure which Anthropic-specific headers belong in the template.

List Memories, a beta endpoint of the Claude API on Amazon Bedrock, accepts two optional headers. `anthropic-version` is a string, and `anthropic-beta` is an array of beta names. The reference example for this endpoint sends both, with these values:

```
anthropic-version: 2026-10-21
anthropic-beta: managed-agents-2026-04-01
```

Greta copies the two lines into her template for `GET /anthropic/v1/memory_stores/{memory_store_id}/memories`. They sit alongside the AWS SigV4 signing that the same example uses to authenticate the request.